A keep-tail compaction request body (Claude Messages API, beta header `compact-2026-09-04`) carries only the turns to be summarized. For a two-turn history where the second turn is kept verbatim, `messages` contains the first `user` message and its `assistant` reply, alongside the `compaction` field:

```json
{
  "model": "claude-opus-5-6",
  "max_tokens": 16000,
  "messages": [
    {
      "role": "user",
      "content": "I am building a recipe app. Help me name the main entities in the data model."
    },
    {
      "role": "assistant",
      "content": "Start with Recipe, Ingredient, and Step. Add a RecipeIngredient entry that holds the quantity and unit for each ingredient in a recipe."
    }
  ],
  "compaction": { "type": "summarize" }
}
```